**The status that settles whether OAuth is right**

Server logs at a veterinary clinic chain show a token request arriving, and the developer who built its appointment-lookup tool wonders whether that counts as success. The tool is an MCP server on a private network, reached from Claude Enterprise through an MCP tunnel, and members sign in through the company's identity provider with OAuth.

The result to read is in claude.ai. A member connects the server's connector from their own connector settings, on a device that can reach the authorization endpoint (the sign-in URL that the browser loads). The member signs in and approves access. If the OAuth setup is correct, the connector then shows as connected. That status covers sign-in only, so the appointment tools need a separate tool call through the tunnel.